The browser toolset class, in beta, is part of Anthropic's Python and TypeScript SDKs for Claude Platform. The SDK toolsets, along with partner integrations, are the recommended place to begin with browser use, the feature that lets Claude work with webpages in a browser your application runs. The alternative is to handle Claude's browser tool calls yourself.